**Q: Is it right that Claude matched human graders about three-quarters of the time in Prosper Global's test?**

Yes. In a controlled test at Prosper Global, a member of the CARM team (the Community Accountability Reporting Mechanism, which handles community feedback) ran 20 real feedback cases through Claude. The cases were graded against the team's standard guidance, and the results were then compared with the original grades from trained human graders. Claude's proposed severity grades agreed with the human grades about 75% of the time. The figure comes from that set of 20 cases, and the Claude for Nonprofits case study that reports it does not name the Claude model version used.